Cloud sessions, cloud scheduled tasks, and Remote Control are unavailable under one of the two HIPAA configurations that can apply to Claude Code. That one covers local sessions of Claude Code and Cowork, which Anthropic labels "(local mode)", and it is known as the earlier HIPAA configuration. An organization might have it instead of the unified HIPAA configuration for Claude Enterprise plans, which does include those three features in its scope.